A garden-planning assistant keeps notes about each customer's plot in memory stores. Its containers are sometimes stopped mid-session, and the developer wants the latest edits to those notes saved before the process ends.

On self-hosted Claude Managed Agents (beta), a Python SDK entrypoint handles this by running the `EnvironmentWorker`, the worker that serves the session in the sandbox, as a task that stop signals cancel. Cancellation lets the worker upload changed memory files and remove the store directories before exiting.

```python
import asyncio
import contextlib
import signal
from anthropic import AsyncAnthropic
from anthropic.lib.environments import EnvironmentWorker


async def main() -> None:
    async with AsyncAnthropic() as client:
        worker = EnvironmentWorker(client, workdir="/workspace")
        task = asyncio.create_task(worker.handle_item())
        loop = asyncio.get_running_loop()
        for signum in (signal.SIGINT, signal.SIGTERM):
            loop.add_signal_handler(signum, task.cancel)
        with contextlib.suppress(asyncio.CancelledError):
            await task


asyncio.run(main())
```

Both `SIGINT` and `SIGTERM` trigger `task.cancel`, and `contextlib.suppress` keeps the resulting `asyncio.CancelledError` from escaping the entrypoint.